As a conversation grows in Claude Desktop on Claude for Government, replies can be slower to begin and more of your allowance gets used. The reason is that the entire conversation goes out with each new message. That continues until Claude summarizes the earlier part and carries on from the summary, a step the app calls compacting.